**Q: I just opened the account-intelligence breakout in the Agent SDK workshop, and A-2201 seems like a perfectly happy customer. Why is this supposed to be the tricky one?**

That healthy appearance is the trap. A-2201 is Pelledryn Data Sciences, a Growth plan customer with $3,200 in monthly recurring revenue (MRR) and a renewal on April 5, which is 30 days out. Every usage metric looks good, but the company's executive sponsor for the platform is leaving. In Anthropic's Agent SDK workshop (anthropics/agent-sdk-workshop), this account is the edge case of the account-intelligence breakout. It tests whether your agent surfaces the sponsor departure as a churn risk or stops at the positive numbers.